**Matter Workspaces in the ai-governance-legal Plugin**

A lawyer in private practice, whether solo, at a small firm or at a large firm, usually carries many engagements at once, and context from one of them must not leak into another. The ai-governance-legal plugin in Anthropic's claude-for-legal GitHub repository addresses this with a skill named matter-workspace. A *matter workspace* holds the context of one client or engagement apart from every other, and the skill describes itself as "the thin file-management layer" that keeps this separation in place.

The skill applies in three kinds of situation. The first is work that spans multiple clients or matters. The second is a direct request, when the user says "new matter", "switch matter", "list matters" or "close matter". The third arises inside the plugin, when any substantive skill needs to know which matter it is working in.

Separation is governed by the practice-level `CLAUDE.md`, the file that holds the plugin's practice profile. The skill tells Claude never to read across matters unless the `Cross-matter context` setting in that file is `on`. It also tells Claude to show the user what changed and to obtain confirmation before writing.

Workspaces are off by default. In-house users never see them and run at practice level only, meaning that they work from the practice profile with no active matter. A private-practice user gets them during the cold-start interview, which is the plugin's first-run setup conversation. They can also be turned on by editing the `## Matter workspaces` section of the practice-level `CLAUDE.md`.